**Choosing a profile and relocating the AWS files**

Unless told otherwise, Claude Code on Amazon Bedrock treats the AWS profile called `default` as the active one. If your AWS files live outside their default locations, give the path of the shared credentials file in `AWS_SHARED_CREDENTIALS_FILE`, or the path of the shared config file in `AWS_CONFIG_FILE`. To make a profile other than `default` active, put its name in the `AWS_PROFILE` environment variable.